A project administrator at an engineering company has one recorded committee call and several documents to produce from it by noon. The call was captured by tl;dv, an AI notetaker and meeting recorder, and she wants to know what she can ask Claude about a single meeting.

The listing for the tl;dv connector for Claude suggests five such requests, each with a sample prompt. For the full text, it offers "Get the transcript from yesterday's product sync." A summary with tasks can start from "What were the action items from the Acme kickoff call?" The minutes example is closest to her job: "Turn Monday's steering committee call into formatted minutes." To jump to the highlights, the listing suggests "What were the key moments in the Northwind demo?" An email comes from "Draft a follow-up to Northwind based on the demo call." She swaps in her own meeting's name.